Turning a one-line request into something a loop can work through is the job of an opening session that writes it out as `BUILD_PLAN.md`. The anthropics/cwc-long-running-agents README calls this the planner agent pattern. Keeping sessions going is a separate job: limit how long each one lasts, and let an outer script launch its successor to pick the next feature, build, evaluate and reset. That pattern is the unattended loop, for which the README cites the `ralph-loop` plugin. Both appear among its next-layer patterns.